A hobbyist developer on a Claude Max plan has been claiming the plan's monthly API credits to run a small side project. She's now getting the plan refunded and worries that her project will stop the moment the refund goes through, or hopes the leftover balance might come back as cash.

Neither happens. When a Claude Max, Ultra, or Team plan is refunded, new monthly API credits stop arriving. Credits she already holds remain usable until they expire, so her project can keep drawing on them for that period. Those existing credits can't be refunded. The practical plan is to use the remaining balance before its expiry and to expect no further monthly credits from the refunded plan.